**Q: What does `data-consolidate` do when keys don't match? Fix them, or just count them?**

It proposes. The approval gate in this Claude for Manufacturing skill reads "Propose the fix; never apply it silently." For every class of key mismatch, Claude is told to produce the correction rather than a count, as in the skill's example: "37 records match if the `Rev 2` suffix is stripped; apply?" Where a class has no automatic fix, Claude must say so explicitly. One or the other is always shown, and applying a fix always needs an explicit yes. The skill describes a flagged mismatch with neither a proposed fix nor a stated reason as work handed back to the user, which is the thing it exists to stop.